When the deployment helper for a ticketing website kicks off a slow test run, the developer wants Claude to know which job began, so that it can tell the user something concrete.

Async tools on the Claude Messages API leave room for that. A running result, the `tool_result` block with `status: "running"` that keeps a call open, can carry `content` alongside the status:

```json
{ "type": "tool_result", "tool_use_id": "toolu_01", "content": "Started job 12. The tests are still running.", "status": "running" }
```

The `content` tells Claude what was started, while `status` is the part that holds the call open. The real outcome follows later in another `tool_result` block for `toolu_01`. The application sends the running result right away and declares `{ "type": "wait_20261101", "name": "wait" }` in `tools`. The call must target a custom tool that the request defines, and the model must be Claude Opus 4.8 or newer.